**`tool_result` / `toolResult` in a hand-written two-toolset loop**

`tool_result` (Python) or `toolResult` (TypeScript) is what you use on a toolset instance to answer a call when you write the agentic loop yourself instead of using the Claude SDK's tool runner. With the beta browser and computer toolsets in one request, use it on the instance whose `toolset_name` (`toolsetName` in TypeScript) equals the call's `toolset_name`. Keep a separate record of failed calls for each toolset within a turn. A call skipped after a failure is answered with the skipped-call text of its own toolset.